Placing an order and moving money are two actions absent from the one interface that links a retailer's services to its customer-facing Claude agent in Anthropic's commerce blueprint. The developer writes the implementation, covering fulfillment, policy, order, preferences, cart, and catalog services, and the agent reaches those systems through it. This is the backend interface of the shopping agent in the open-source Claude for commerce blueprint.